**Asking for an estate review in Claude for Financial Advisors**

An advisor who asks "are [client]'s beneficiaries up to date" or "does [client]'s estate plan match their accounts" is using wording that Anthropic's Claude for Financial Advisors plugin ties to a particular skill. The same holds for "check [client]'s trust funding", "estate plan review for [client]", "estate brief", "estate meeting brief" and "estate and tax brief", where [client] is a placeholder for the client's name. All seven are listed as triggers for estate-and-tax-brief.